The marketing-claims-review skill in Anthropic's claude-for-legal product-legal plugin limits citations to standards that map to a specific quoted claim. Its reasoning is that a blanket list of every FTC guideline, NAD practice note or sector rule makes the load-bearing ones invisible. Claude is told not to cite the Endorsement Guides (16 CFR Part 255) unless the copy contains an endorsement, testimonial or influencer content. Disclosure-overlay rules appear only if a claim triggers the overlay, and a sector regulator only if the copy targets or implicates that sector.